**What's the right command to apply a Claude Security plugin patch by hand? Can I batch them all into one PR?**

Open the patch's note, `F<n>.md`, before anything else. The Claude Security plugin for Claude Code puts the exact command there, and it looks like this:

```bash
git -C "$(git rev-parse --show-toplevel)" apply CLAUDE-SECURITY-<timestamp>/patches/F1.patch
```

Here `<timestamp>` is part of your report directory's name, and `F1` is the finding's ID. Run it from your shell at the repository root.

Don't batch them. Give every patch a pull request of its own, so that each one can be reviewed and tested independently. Should `git apply` refuse a patch, go back to that patch's note and read it.